**Q: We pasted Anthropic's payments block into our Claude agent's system prompt and plan to ship Friday. Anything left to do?**

Two things. The first is human approval. The "Payments, account numbers, and financial records" block steers Claude but enforces nothing, so any tool able to move money needs a person approving each call to it. If you run on Claude Managed Agents, Anthropic's "Approve risky actions" guidance is the place to look.

The second is testing. Run the agent on your own tasks with the block in place, because the block can change how Claude handles ordinary work. Its instructions reach beyond payments to account numbers, statements that a check was done, figures in reports, and messages written in a person's name, so include tasks of those kinds.